Machining data, collected in group 7 of the onboarding interview of Anthropic's Claude for Manufacturing plugin, feeds the hours ladder of the `quote-build` skill when a part has no current routing. It records each machine class with its work centers, cell, setup hours and tool-change minutes. Every figure is marked `measured` or `assumed`. An assumed figure is still used, but it is named whenever it drives a variance.